A conference organizer is tired of event posters that look like a memo with a colored border. She asks what separates a designed piece from a page of information with ornaments attached.

The canvas-design skill, published by Anthropic in the anthropics/skills repository on GitHub, addresses this in a principle it calls pure design: "This is about making ART OBJECTS, not documents with decoration."

A companion principle, artistic freedom, concerns how the work gets there. The skill runs in two steps. Claude writes a design philosophy, an aesthetic worldview saved as a .md file, and then "the next Claude" interprets that philosophy visually. Because the second step is an interpretation, the philosophy should provide creative room for it. The organizer's poster is therefore planned as an art object, and the written philosophy leaves the visual choices open enough to be interpreted.